Anjali's reminder bot sends Claude the same three tool descriptions with every request. The tools never change, and she would like Claude to stop redoing the work of reading them each time.

Prompt caching handles this with a cache breakpoint on a tool definition. In Python, she adds `cache_control` to the last tool's schema, so everything up to that tool is cached:

```python
tools = [
  add_duration_to_datetime_schema,
  get_current_datetime_schema,
  {
    "name": "set_reminder",
    "description": "Sets a reminder...",
    "input_schema": { ... },
    "cache_control": {"type": "ephemeral"}
  }
]
```

Tools come before the system prompt and messages when fed into Claude, so this breakpoint leaves those uncached. The tools must stay identical between requests, and together they must reach the model's minimum length for caching (4,096 tokens on Claude Haiku 4.5), or they are processed without caching.